**When the client lacks the suggested model in MCP sampling**

Suppose a Model Context Protocol (MCP) client can reach Gemini but not Claude, and a server's completion request suggests `claude-3-sonnet`. The client might answer with `gemini-1.5-pro`, chosen for its similar capabilities. The specification permits this substitution without requiring it: clients MAY map model hints, the suggestions in a sampling request's `hints` array, to another provider's equivalent models. Protocol version `2026-07-28` deprecates the sampling feature and advises new implementations not to adopt it.